A translator using a subtitle tool notices that she uploaded the wrong cut of a film while Claude is already producing the subtitle file. She wants to halt the job and then ask Claude a question before starting over.

The job is an outcome in Claude Managed Agents (beta), where the agent revises a deliverable and a grader scores it against a rubric. The tool sends a `user.interrupt` event. That pauses the current outcome, marks it with `result: "interrupted"` and leaves the session `idle`. From there the tool can send her question as a conversational `user.message`, or send a new `user.define_outcome` for the correct cut.

An interrupt sent while the session is paused at its budget behaves differently: it is accepted and ignored, and the outcome stays active. The tool should therefore confirm the halt from the `interrupted` result before telling her that the job stopped.